# Prompt critique: a developer-tool interface brief for Claude Sonnet 5

**Submitted brief**

```text
Build a UI for our log viewer. Make it clean and minimal.
```

**Weakness.** The brief is open-ended, and on such briefs Claude Sonnet 5 might fall back on one consistent house style. Dev tools are among the products that this default can suit poorly, along with dashboards, fintech, healthcare, and enterprise apps. "Make it clean and minimal" is a generic instruction, and instructions of that kind tend to swap one fixed palette for another.

**First change: replace adjectives with a spec.** Claude Sonnet 5 follows explicit specs precisely, so describing a concrete alternative works reliably. Name the visual direction, layout, corner radius, typography, sections, hover behavior, and hex colors. For example:

```text
Use a cold monochrome direction with clear horizontal sections and a centered max-width container.
Use 4px corner radius and a square, angular sans-serif.
Sections: filter bar, log table, detail panel.
Buttons are flat, with transition: all 160ms ease out on hover.
Palette: #E9ECEC, #C9D2D4, #8C9A9E, #44545B, #11171B.
```

**Second change: add a short system-prompt directive.** This one steers Claude Sonnet 5 away from the generic patterns that users call the "AI slop" aesthetic, and it works well next to a concrete spec:

```text
<frontend_aesthetics>
NEVER use generic AI-generated aesthetics like overused font families (Inter, Roboto, Arial, system fonts), cliched color schemes (particularly purple gradients on white or dark backgrounds), predictable layouts and component patterns, and cookie-cutter design that lacks context-specific character. Use unique fonts, cohesive colors and themes, and animations for effects and micro-interactions.
</frontend_aesthetics>
```

For a fuller treatment, see the frontend-design skill in the anthropics/claude-code GitHub repository.